**`/remote-control` in the Claude Code VS Code extension**

`/remote-control` came to the Claude Code extension for VS Code in version 2.1.79 on March 18, 2026. The command bridged the current session to claude.ai/code, and from there the user could continue the same session in a browser or on a phone.

```
/remote-control
```